A client that loses the earliest events of a Claude Managed Agents session may have sent its first message too soon. The agent can begin processing that message and emitting events before the client has attached to the event stream. The fix is an ordering rule, "stream first, then send": open the stream, and only afterward send the event that starts the work. In the TypeScript SDK's beta API, that means awaiting `client.beta.sessions.events.stream(session.id)` ahead of `client.beta.sessions.events.send()`.